Group totals, page numbers, expressions, bands, `XRLabel`/`XRTable` and `XtraReport` classes are among the topics of one skill in Dx Reporting, the Claude marketplace plugin for DevExpress XtraReports. That skill works on reports written in code: it builds them, changes them and fixes them through the XtraReports runtime API, on .NET and on .NET Framework. Its name is `devexpress-reports-core`.